**Support thread: "I can't tell what the advisor was asked"**

**Tomasz:** I'm calling the Messages API with the beta advisor tool (header `advisor-tool-2026-03-01`). `claude-sonnet-5` is my executor, the model doing the task, and `claude-opus-5-6` is the advisor it consults for guidance. My logs show a `server_tool_use` block named `advisor` with nothing in `input`. Is the question getting dropped?

**Support:** Nothing is dropped. An empty `input` is the expected shape. The executor only signals that now is the moment to consult, and the server passes the executor's transcript to the advisor as quoted context.

**Tomasz:** What does that transcript contain?

**Support:** Your system prompt, the tool definitions, earlier turns, tool results, and whatever text the executor has written so far in the current turn. The advisor sees the tool definitions but cannot use them: it runs with no tools and no context management, under a system prompt that Anthropic supplies.

**Tomasz:** And the executor's thinking?

**Support:** Don't count on it. A plan that exists only in the executor's thinking blocks might never reach the advisor. In the other direction, the executor gets the advice text and not the advisor's thinking.

**Tomasz:** One more. I found the `advisor_tool_result` block in `content`, but I can't read it.

**Support:** `claude-opus-5-6` returns encrypted advice. Your executor can read it, and your application can't. Change the `model` in the advisor tool definition to `claude-opus-4-8` if you want to inspect the advice yourself. If you move to the C# or Go SDK, look under `Content`.